The inventory-planner skill, part of Anthropic's small-business plugin, works out what a business should reorder and when. If Google Calendar is connected, the skill has Claude offer the owner a recurring calendar block set aside for the restock decision. The skill's stated view is that this "works far better as a rhythm than as a fire drill."